A command-line tool that reorganizes photo libraries with Claude has one status line in the terminal. Its author makes an extra model call to squeeze each reasoning summary into a short label.

The Messages API can supply titles itself. Send the beta header `thinking-display-titles-2026-12-01` and set `thinking.display`, which picks the text that thinking blocks hold, to `"titles"`:

```json
"thinking": {"type": "adaptive", "display": "titles"}
```

A progress update block then holds at most one title. A reasoning block holds zero or more thinking titles, if the response is streamed, so the tool should stream to get those. Either kind of block may carry no title, and the status line has to handle that. The setting doesn't change what Claude generates or what is billed.